**Q: Where does `/legal-clinic:ramp` get its information about my clinic, and what happens if nobody has configured it?**

The ramp skill, which onboards students in the legal-clinic plugin of Anthropic's anthropics/claude-for-legal repository, loads its context from this file:

```
~/.claude/plugins/config/claude-for-legal/legal-clinic/CLAUDE.md
```

It holds the clinic profile, practice areas, jurisdiction, handbook path, supervision style and practice-area templates. Claude is instructed to check the file before starting the walkthrough. If it is missing, or still contains placeholders, the skill tells Claude to respond: "The clinic hasn't been set up yet. Ask [supervising professor] to run `/cold-start-interview` first." The bracketed text stands for the clinic's supervising professor, who is the person responsible for running the setup command.